**Fixing a mismatched spinner animation in a Claude Code theme**

When the spinner's animated gradient looks mismatched under a Claude Code custom theme, look at its lighter color, which comes from a shimmer variant paired with the base token. The fix is to override both. Six base tokens have such a partner: `claude` has `claudeShimmer`, `warning` has `warningShimmer`, `permission` has `permissionShimmer`, `promptBorder` has `promptBorderShimmer`, `inactive` has `inactiveShimmer`, and `fastMode` has `fastModeShimmer`. For example, in a file in `~/.claude/themes/`:

```json
{
  "name": "Matched warning",
  "overrides": {
    "warning": "#f59e0b",
    "warningShimmer": "#fde68a"
  }
}
```